# Worked example: recording one tool-using eval case

A trading assistant built on Claude is evaluated with the `/claude-api build-eval` layout. One case asks for a stock price, and the runner writes a row to `results.jsonl` (wrapped here, with placeholders in angle brackets):

```json
{"prompt_id": "q1", "prompt": "What's AAPL trading at?",
 "tags": ["quotes", "easy"], "meta": {"origin_id": "a17"},
 "stop_reason": "<from the response>", "status": "ok",
 "grade": {"correct": 1.0},
 "explanation": {"correct": "Price matches the tool result."},
 "model": "<from the response>", "latency_s": 2.1}
```

The row has the standard fields, with `latency_s` as its side-channel metric. Tag order matters: `quotes` comes first, so it is the grouping key and the section header in the eval table, while `easy` appears as a chip beside the prompt. The provenance ID sits in `meta`, which is preserved and never displayed. Here `grade` is a `{metric_id: number}` dict, though a bool or a number is also valid for a single metric. The optional `explanation` maps metric ids to text for judge rubrics.

The full conversation goes to `traces/<id>_rep<k>.json`:

```json
[
  {"role": "system", "content": "You are a helpful trading assistant."},
  {"role": "user", "content": "What's AAPL trading at?"},
  {"role": "tool_call", "name": "get_quote",
   "content": "{\n  \"symbol\": \"AAPL\"\n}",
   "thinking": "Need the current price."},
  {"role": "tool_result", "content": "{\"price\": 187.42}"},
  {"role": "assistant", "content": "AAPL is trading at $187.42."}
]
```

All five permitted roles occur in this list. The tool call is a separate entry whose `content` is the pretty-printed arguments, and the result is another entry. Extended thinking that came just before the call is stored in that turn's `thinking` field. Turns may also carry an optional `attachments` field.